A university library's systems administrator wants her catalog agent to answer ordinary lookups but never download the whole collection in one go. She dreads creating yet another role for each variation.

Attribute-based access control (ABAC), as Anthropic's Zero Trust for AI Agents guide describes it, fits this need. ABAC evaluates multiple factors before granting access, such as agent identity, resource sensitivity, requested action, time of day, source location and current risk score. That context allows policies like permitting routine queries while blocking bulk exports, which is her case, or allowing read access to low-sensitivity data while requiring step-up authentication for sensitive records. Because ABAC policies adapt to circumstances, she does not need a new role for every access pattern.